# Decision Guide: Revising a Draft Math Check under k12-check-for-understanding

The `k12-check-for-understanding` skill in Anthropic's anthropics/k12-teacher-skills repository sets rules for the formative math checks Claude writes. These questions turn several of the rules into revision decisions.

**Does the draft have more than three items?** Cut it to 1–3. The skill holds that a single discriminating item is worth more than three that fail to discriminate.

**Does the format fit the rigor, the kind of demand the standard makes?** For a procedural standard, make constructed response primary and keep at most one multiple-choice item. For application, use constructed response that shows approach and reasoning. For a conceptual standard, pick multiple choice, multiple select or constructed response according to which reveals understanding rather than computation.

**Are the numbers outside the range the standard and grade expect?** Bring them back. Values above the range turn a conceptual check into an arithmetic obstacle course, and values below it let a student just count.

**Is any wording above grade level?** Rewrite it, whether it appears in a stem, choice, direction or figure `<title>`/`<desc>`, because it can send a student to a wrong choice that signals a misconception they lack. Keep terms the grade teaches, such as *numerator* in grade 3, and replace *determine* with *find*. Quote the standard verbatim in the teacher's meta block.

**Does a stem or choice give something away?** Remove any annotation, symbol, label, bolding or formatting that marks the key, mentions an error pattern or names a next step, so the handout can be given out unedited.

**Do two teacher-note rows lead to the same next step?** The skill says the data then isn't working. Each item's notes need two or three sentences distinguishing one shared prior-grade gap from scattered on-grade confusions that each need different handling.